**Q: Will the clinical-trial-protocol skill barrel straight from research into the next stage, or do I get a chance to look at what it found first?**

You get a checkpoint. At the end of its research step, Anthropic's clinical-trial-protocol skill (healthcare plugin, anthropics/healthcare repository) tells Claude to create an artifact with a concise summary. The summary covers the steps taken and key findings, the regulatory pathway determination, the clinical trial search results, and the next steps for protocol development.

Claude is then instructed to stop and ask: "Would you like me to proceed with the research step?" It continues to the skill's next step only if you confirm.